Rashid is a freelance analyst preparing a monthly report for a coffee roaster. The client wants figures on where the brand shows up in AI assistants' replies and which sources those replies cite. He needs to know what data he can pull while working in Claude.

The OpenLens plugin for Claude measures how a brand appears in AI-generated answers across ChatGPT, Perplexity, Google AI, Gemini, Grok, Claude, and DeepSeek. Among its tools, seven retrieve visibility data, and each name begins with `get_`:

- `get_mentions`
- `get_citations`
- `get_topic_visibility`
- `get_prompt_performance`
- `get_prompt_results`
- `get_attribute_breakdown`
- `get_engine_patterns`

For the roaster's two requests, `get_mentions` and `get_citations` are the closest matches by name. Rashid gets access to them by connecting OpenLens to Claude from claude.com/marketplace/plugins/openlens.